**Porting a single GitHub agent to a lead and a researcher (Python SDK)**

Start from one agent in Claude Managed Agents (beta, header `managed-agents-2026-04-01`) that both plans work and reads GitHub through an MCP server. Splitting it gives the GitHub job to a subagent, which is an agent that the lead delegates to.

The GitHub connection moves first. It has two parts: an `mcp_servers` entry with `"type": "url"`, a `name` and a `url`, and an `mcp_toolset` entry in `tools` whose `mcp_server_name` repeats that name.

```python
research_agent = client.beta.agents.create(
    name="researcher",
    model="claude-haiku-5-5",
    mcp_servers=[
        {"type": "url", "name": "github", "url": "https://api.githubcopilot.com/mcp/"},
    ],
    tools=[{"type": "mcp_toolset", "mcp_server_name": "github"}],
)
```

The lead comes second, because it needs the researcher's ID. It can run a different model.

```python
lead_agent = client.beta.agents.create(
    name="lead",
    model="claude-opus-5-6",
    tools=[{"type": "agent_toolset_20260401"}],
    multiagent={
        "type": "multiagent_20261001",
        "subagents": {
            "type": "enabled",
            "predefined_agents": [{"type": "agent", "id": research_agent.id}],
        },
    },
)
```

After the split, the lead has no GitHub access, since MCP servers belong to the definition that declares them. Inline agents, which are unsaved agents that the lead defines when it delegates, have no definition and use the lead's MCP servers and tools, so they can't reach GitHub here either.

The credential doesn't move to the researcher. It stays in a vault that you attach when you create the session, the third step:

```python
session = client.beta.sessions.create(
    agent=lead_agent.id,
    environment_id=environment.id,
    vault_ids=[vault.id],
)
```

Each agent works in its own session thread, and `vault_ids` covers all of them. Supply a credential for every MCP server that any agent uses, including one such as `github` that only a subagent declares.

On Amazon Bedrock, the `multiagent_20261001` type is not available; the `multiagent` block there takes only the `coordinator` type.